**Code review: a Python request handler for Claude Managed Agents**

A developer submitted this handler, which uses the Anthropic Python SDK's `beta` namespace to run a coding task for each incoming request:

```python
import anthropic

def handle_request(environment_id):
    client = anthropic.Anthropic(api_key="your-api-key")
    agent = client.beta.agents.create(
        name="Coding Assistant",
        model="claude-opus-5-6",
        tools=[{
            "type": "agent_toolset_20260401",
            "default_config": {"enabled": True, "permission_policy": {"type": "auto"}},
            "configs": [
                {"name": "web_fetch", "enabled": True},
                {"name": "web_search", "enabled": True},
            ],
        }],
    )
    return client.beta.sessions.create(agent=agent.id, environment_id=environment_id)
```

**Agent creation is in the request path.** Managed Agents agents persist and are reusable. Move `agents.create` into setup, save the ID it returns, and hand that ID to each `sessions.create` call.

**The key is hardcoded.** The `api_key` argument is intended only for injecting one specific key. Nothing here requires that. `anthropic.Anthropic()` picks up `ANTHROPIC_API_KEY`, `ANTHROPIC_AUTH_TOKEN` or an `ant auth login` profile.

**Both web tools are on.** The task description mentions no need for the web. `web_fetch` and `web_search` should be set to `"enabled": False` unless the job as described calls for web access, and an open-ended coding assistant does not qualify.

**The agent reference is valid.** Passing the bare ID is one of two accepted forms. The other adds the version: `{"type": "agent", "id": ..., "version": ...}`.

The revised handler:

```python
client = anthropic.Anthropic()

def handle_request(agent_id, environment_id):
    return client.beta.sessions.create(
        agent=agent_id,
        environment_id=environment_id,
        async_tools={"type": "enabled"},
    )
```